An intranet developer at an engineering firm keeps a hand-typed list that maps course codes to readable names for a page showing staff progress in Claude Academy. He would like to stop maintaining it.

The Claude API's List Academy Enrollments endpoint (`GET /v1/organizations/academy/enrollments`) already supplies the name. Each Academy Enrollment includes `course_title`, the course's current title in English, next to the course's ID:

```json
"course_id": "acco_tk9do23ky8ac",
"course_title": "Claude Code 101"
```

His page still has to handle a missing title, because `course_title` is null when the course is no longer offered to the organization. In that case he can display `course_id` instead.

To call the endpoint, his firm must be a Claude Enterprise organization and use an Admin API key with the `read:academy` scope. Organizations on Claude Platform (Claude Console) or with HIPAA readiness enabled have no access.